**How does Claude learn about my string length rule?**

*PHP SDK, structured outputs. If I set `minLength` and `maxLength` on a product blurb, in what form does Claude see them, and who checks the result?*

Claude sees them only as text. The Claude PHP SDK removes `minLength` and `maxLength` from the schema it sends and appends them to the property's description. The checking is done by the SDK, which validates the response against both limits. The Claude API does not enforce either one.

```php
#[Constrained(description: 'Product blurb', minLength: 20, maxLength: 200)]
public string $blurb;
```

For this property, the sent schema has a string field whose description carries your wording plus the two length limits. `#[Constrained]` is the SDK's attribute for property constraints, and `minimum`, `maximum` and `multipleOf` get the same treatment as the length arguments.